**Q: Am I right that in Hostinger Horizons, Claude produces more than the code, and that it all comes from one request?**

Yes. Anthropic's case study says that Claude powers the core of Hostinger Horizons, Hostinger's AI website and web app builder. Claude interprets the description a user writes and generates a website from a single API call, which is one request from Hostinger's software to the model. The generated site comes complete with four things: the codebase, the layouts, professional copy (the written text on the pages), and SEO structure, meaning organization suited to search engine optimization. The case study refers to Claude and Claude family models without naming a specific model version.